**One opening request, then one request per pause**

Picture a 20,000-word guide that needs three requests before `claude-opus-5-6` completes it. An application that drives this by hand opens with a request that turns the feature on. The response pauses and carries a token, so request two returns that token. Request two pauses as well, and request three returns the newer token and finishes the turn. This enable-then-return cycle is how manual resuming works in Resumable Messages, a Claude API beta. The alternative is automatic resuming in the SDK, for example `BetaAutoResumeMiddleware` in Python.